**`status` on a security posture control**

The `status` field gives the reason behind a control's `rating` in the response of `GET /v1/compliance/organizations/{organization_id}/security_posture`, part of Claude's Compliance API. The `rating` is the control's overall result (`descriptive`, `failed`, `not_attested` or `passed`), and it follows from `status`. The set of `status` values is open: more can be added. A client that receives a `status` it does not know should count that control according to its `rating`.